**I assumed the Popups Design & Copy - Automations.app plugin only writes a catchy headline, and I'd have to write the rest of the popup text myself. Is that right?**

No, the plugin's copywriting goes further than the headline. Its listing in the Claude marketplace names five kinds of text that Popups Design & Copy - Automations.app writes: headlines, offers, calls to action, signup forms and success messages. That covers the line that opens the popup, the offer it presents, the prompt asking the visitor to act, the form they fill in and the success message. The plugin works from your website URL and brand kit, and it produces the popup design and mobile-ready HTML previews alongside the copy.